The upkeep step (Step 5) of Anthropic's single-agent-loop-kit treats one round of upkeep edits as one change. Its reason is that editing the system prompt, removing a skill or rewriting a tool description changes what every task sees. The gathered change gets three things: its own variant, a comparison with the last kept variant, and a check-in. The check-in has two parts, with the size of the run covered before it and a decision to keep, fix or revert made after it.